A marketing consultant's income jumped this year, and she cannot yet tell what her final tax bill will be. She wants to know the least she can pay in during the year without being penalized for underpaying.

The answer is the safe harbor rule. As given for the 2025 tax year in the calculation-assumptions reference of the tax-season-organizer skill, part of Anthropic's small-business plugin, total estimated payments must be at least the lesser of two amounts to avoid underpayment penalties:

- 100% of prior-year tax liability, or 110% if prior-year AGI (adjusted gross income) exceeded USD 150,000
- 90% of current-year tax liability

If her prior-year AGI was above USD 150,000, the first amount uses 110%. Her accountant should confirm the prior-year tax figures, and the reference's 2025 numbers should be checked before use for any other tax year.